Troubleshooting a Claude API integration in Python can start with turning on the SDK's own logs. Doing so takes an environment variable, which is set to either `info` or `debug`. The `anthropic` package then writes its messages by way of the standard library's `logging` module. The variable that the Anthropic Python SDK reads for this purpose is `ANTHROPIC_LOG`:

```bash
export ANTHROPIC_LOG=debug
```